Positive results, including ones the team hadn't expected, showed up even in the early weeks of an experiment whose outcome had been uncertain, Kristy Crabtree said in a Q&A with Anthropic. The experiment examined whether Claude could efficiently produce high-quality visualizations from tally-sheet data in inconsistent formats, and whether people would trust them, be able to use them where connectivity is low or poor, and draw on them for program decisions. It was the International Rescue Committee's pilot in Burkina Faso.